**ANTHROPIC_WORKSPACE_ID seems to do nothing**

*So I set `ANTHROPIC_WORKSPACE_ID` next to my API key, figuring the Claude C# SDK would pick it up and send the workspace header for me. I can't see it on any request. What did I get wrong?*

The assumption doesn't hold for API key authentication. With an API key, setting `ANTHROPIC_WORKSPACE_ID` causes the C# SDK to send no header. You can send `anthropic-workspace-id` yourself through `ExtraHeaders`, the client option whose headers go out on every request:

```csharp
AnthropicClient client = new(new ClientOptions
{
    ExtraHeaders = new Dictionary<string, string> { ["anthropic-workspace-id"] = "wrkspc_..." },
});
```

The program should include `using Anthropic.Core;`. For an existing client, `WithOptions` sets `ExtraHeaders` on a copy.